Every Monday, an airline's IT administrator wants a terminal command that shows which employees are still waiting for an answer about a larger Claude allowance.

Those asks are spend limit increase requests, created when a member clicks **Request more usage** in claude.ai. The Spend Limits API, which is limited to Claude Enterprise organizations, lists them, and the `pending` status selects the ones awaiting admin action. In the Python SDK:

```python
import anthropic

client = anthropic.Anthropic()

waiting = client.beta.organization.spend_limits.increase_requests.list(
    status=["pending"], limit=50
)

for increase_request in waiting:
    print(f"{increase_request.id}: {increase_request.status}")
```

`status` is a list even when it holds a single value, and `limit=50` caps the rows in a page of results. Each item exposes an `id` and a `status`; the `id` is what approve and deny calls take. Use an Enterprise Admin API key with `read:spend_limits`.